Anthropic's article "What are the key benefits of transitioning to agentic coding for software development?" describes a division of labor between AI agents and developers. Agents, which execute tasks autonomously across the development workflow, handle the implementation details. Developers concentrate on architecture, user experience and business logic. The article also states that the technology has matured from an experimental concept into production-ready systems that developers can rely on daily.